`redo-process-return` is a skill included in the Redo plugin on the Claude marketplace. The plugin's listing says to use it when a Redo merchant wants to accept, reject, refund, restock, approve, close or reopen a return. It is also the skill for a merchant who asks why a return can't be processed. Its coverage includes finding the return and confirming each item.